`max_tokens` is a body parameter of the beta Claude Messages API endpoint `POST /v1/messages`. It is a number, its minimum is 0, and it sets the maximum number of tokens to generate before stopping. The value is a ceiling, not a target, because the model may stop before it gets there. The highest value allowed is not the same everywhere: different Claude models have different maximums for this parameter.

```json
{"max_tokens": 1000}
```